**Anatomy of the `claude.googleapis.com` workspace URL**

`claude.googleapis.com` is the host for Claude Models on Google Cloud (Anthropic managed), the Claude API run by Anthropic and reached through your Google Cloud project. Its base URL spells out three identifiers in the path: the project, a location and the workspace.

```text
https://claude.googleapis.com/v1/projects/{project}/locations/global/workspaces/{workspace}/invoke
```

Everything after `/invoke` is an ordinary Claude API path. Adding `/v1/messages` reaches the Messages API, giving a URL that ends in `.../invoke/v1/messages`.